Two founders of a recruiting startup have filled a whiteboard with the design of a bot that attends Zoom interviews. Then one of them asks on whose behalf the bot gets into a meeting and how it signs in. Neither has an answer.

They have made a mistake that the `/build-zoom-bot` skill names directly. The skill belongs to the partner-built Zoom plugin for Claude in Anthropic's `anthropics/knowledge-work-plugins` repository, and its list of common mistakes includes "Designing the bot before defining join authority and auth model." Join authority concerns what entitles the bot to enter a meeting, and the auth model concerns how the app authenticates with Zoom.

The fix is one of order: settle both questions first, then design the bot. The same plugin has a `/setup-zoom-oauth` workflow for choosing the auth model, scopes, and redirect flow for a Zoom app.